**My Python cost logger breaks on Claude responses that have no cache data. What's a safe version of the calculation?**

With the Anthropic Python SDK, treat missing cache writes and cache reads as 0. This version uses Claude Opus 5.5's list prices; change the three prices for another model, since the cache-read multiplier differs by model.

```python
import anthropic

INPUT_PER_MTOK = 4.00  # Claude Opus 5.5
CACHE_READ_PER_MTOK = 0.20
OUTPUT_PER_MTOK = 20.00

client = anthropic.Anthropic()
response = client.messages.create(
    model="claude-opus-5-5",
    max_tokens=1024,
    messages=[{"role": "user", "content": "Name three sorting algorithms."}],
)
usage = response.usage
cache_writes = usage.cache_creation
writes_1h = cache_writes.ephemeral_1h_input_tokens if cache_writes else 0
writes_5m = cache_writes.ephemeral_5m_input_tokens if cache_writes else 0
cost = (
    usage.input_tokens * INPUT_PER_MTOK
    + writes_1h * INPUT_PER_MTOK * 2.0
    + writes_5m * INPUT_PER_MTOK * 1.25
    + (usage.cache_read_input_tokens or 0) * CACHE_READ_PER_MTOK
    + usage.output_tokens * OUTPUT_PER_MTOK
) / 1_000_000
print(f"Request cost: ${cost:.6f}")
```

The `if cache_writes else 0` and `or 0` guards cover the empty cases. Prices are per million tokens, which is why the sum is divided by `1_000_000`.